**If we get access to Enterprise Frontier Safeguards, does it start applying to all our workspaces? And can I back out?**

Getting access doesn't turn Enterprise Frontier Safeguards (EFS, in beta) on for any workspace. On Claude Platform, enabling it for a workspace is a separate step that an Organization Admin performs in the Claude Console.

Access does have an organization-level effect, though: it turns on the Compliance API for your organization. It is also not something you can reverse on your own. To have your organization's EFS access removed, you need to contact your Anthropic account team.